**Text appears bit by bit on my first Claude Managed Agents connection. After my Python client reconnects, replies only show up whole. Did the session forget my preference?**

The session never held it. Live previews, the `event_start` and `event_delta` events that carry text while the model generates, are requested per stream connection through `event_deltas[]`. Your reconnect path is probably opening a stream without that parameter, and such a connection gets the buffered events (the finished `agent.message`, for example) and no previews. Pass it on every connection that should preview, using the Python SDK's beta client:

```python
stream = client.beta.sessions.events.stream(
    session_id=session.id,
    event_deltas=["agent.message"],
)
```

One caveat applies even then: a connection opened after a model request started receives no deltas for that in-flight event.